**I shared my Claude Code session this morning and then kept working in it. The link is just a snapshot from when I shared it, isn't it?**

It isn't a snapshot. People who can open a shared Claude Code cloud session or Remote Control session see the conversation as it stood when you shared it, and they also see messages added afterwards. That continues until you stop sharing, which you do by setting the session's visibility back to **Private**. The messages from your work since this morning are therefore visible to recipients. If the next part of the task involves something they shouldn't read, such as a key pasted into a prompt, switch the session to **Private** before you continue.